**`plugin_ids_added`**

`plugin_ids_added` is an optional string array on the `ccr_agent_proxy_profile_updated` activity in the Claude Compliance API feed (`GET /v1/compliance/activities`). It lists the plugins that an update added to a Claude Code agent proxy profile, a named and reusable bundle of access policy. Entries look like "plugin_01HX...", come in sorted order, and number at most 100. The array is empty when the update added no plugin. It may also be empty for an organization that uses customer-managed encryption keys, or when it is not known whether the organization does.